A developer maintains a build system written in a language with no Anthropic SDK installed, and she wants a shell step that starts a hosted coding agent on Claude Platform. The Managed Agents API works over raw HTTP, so cURL is enough. Each request carries four headers: the content type, the API key, the API version and the beta flag `managed-agents-2026-04-01`. Keeping them in one Bash array avoids retyping them on every call:

```bash
export ANTHROPIC_API_KEY="your-api-key"

HEADERS=(
  -H "Content-Type: application/json"
  -H "x-api-key: $ANTHROPIC_API_KEY"
  -H "anthropic-version: 2026-10-21"
  -H "anthropic-beta: managed-agents-2026-04-01"
)
```

She then passes `"${HEADERS[@]}"` to each `curl` command, whether it targets `/v1/environments`, `/v1/agents` or `/v1/sessions`. The two dates differ: `anthropic-version` is `2026-10-21`, while `anthropic-beta` is `managed-agents-2026-04-01`.